Tomás designs multi-slide explainer posts for a museum's Instagram account. Some of them seem to travel further than others, and his director has asked whether people are keeping them, passing them on, and whether the way the slides are put together matters.

These swipeable posts are carousels, and the Instagram Insights – Automations.app plugin in the Claude marketplace has a skill devoted to them. It is called instagram-carousel-performance. The listing describes it as evaluating four aspects of an Instagram carousel: reach, saves, shares and creative structure. Saves and shares speak to the director's first two questions, and creative structure speaks to the third.

The plugin is meant for professional accounts, and its nine skills are read-only. Tomás would add it through "Add to Claude" on its marketplace page and have it work from an authorized export or data already available in his host.